**Letting the model see a page's error log**

A QA engineer named Tomás has Claude testing a staging site through his own browser driver. He implemented reading the page's console, yet the model never uses it.

In the Anthropic Python SDK's browser toolset (`browser_toolset_20260801`), individual actions are called members, and four of them stay off unless enabled: `file_upload`, `read_console`, `read_network` and `javascript_exec`. The `configs` option turns a member on or off, in the shape `{"<member>": {"enabled": bool}}`.

```py
# MyBrowser subclasses BetaAbstractBrowserToolset20260801
browser = MyBrowser(
    backend,
    configs={"read_console": {"enabled": True}, "read_network": {"enabled": True}},
)
```

Setting `"enabled": False` switches a member off in the same way. Should Tomás later want the model to run scripts or upload files, `configs` alone is not enough. `javascript_exec` and `file_upload` cannot be enabled without a `confirm` option, the callback that is asked before every call.